The DNS provider field on a GKE Standard cluster's page in the Google Cloud console shows which provider the cluster uses, and that answer drives the `gke` setting of the `cma-sandboxes` Helm chart for Claude Managed Agents (beta). When the provider is kube-dns, one more check remains, namely whether NodeLocal DNSCache is running:

```bash
kubectl -n kube-system get pods
```

The cache is running if the output lists `node-local-dns` pods.